Two tickets have outgrown the help desk at a logistics software vendor. A senior agent has confirmed that a label-printing defect needs a code change, and dozens of customers have separately asked for bulk address editing, which doesn't exist yet. The agent needs to know where each belongs.

Anthropic's customer-support plugin has a ticket-triage skill whose routing rules cover both. Engineering receives confirmed bugs needing code fixes, infrastructure issues and performance degradation. Product receives feature requests with significant demand, design decisions and workflow gaps.

The qualifiers matter. A bug goes to Engineering once it is confirmed and needs a code fix; a bug still requiring investigation goes to Tier 2, senior support. The Product rule speaks of feature requests with significant demand. Here the printing defect goes to Engineering and the bulk-editing request to Product.